Streaming a Messages API request that includes Claude's web search tool delivers the search activity as events inside the same stream as the rest of the reply. The events show Claude's decision to search, then the query, then the results, then the cited answer. Between the query and the results the stream pauses, because the search is running during that interval.